An employee asks the help desk why her Claude spending cap differs from a teammate's, and the administrator cannot tell which setting produced either number. List Effective Spend Limits (`GET /v1/organizations/spend_limits/effective`), a beta Claude API endpoint for Claude Enterprise organizations only (not Claude Console), answers this in each row's `source` field, the scope from which the effective limit was inherited. `source` and the row's `scope` are both scope objects with a `type` of `user` (with `user_id`), `seat_tier` (with `seat_tier`), `rbac_group` (with `rbac_group_id`), `organization_service` (with `service`), `organization`, `workspace` (with `workspace_id`) or `usage_tier`. A limit set for that member personally looks like this:

```json
"source": {
  "type": "user",
  "user_id": "user_01WxYzAbCdEfGhJkMnPqRsTu"
}
```